Interleaved thinking is a Claude Platform feature in which Claude thinks between tool calls. Once a tool returns its result, Claude can reason about that result before it makes another call or gives its answer. The benefit shows up in agents: they can adjust their plan to what they actually find, instead of following the plan they started with. An inventory agent that looks up a product and sees weekly sales of 20, 35, and 61 can note the upward trend before deciding what to do next.